**Rules for `oauthCallbackPath`**

`oauthCallbackPath`, stored in `client.json`, holds the custom OAuth callback path of the MCP Inspector web client. The value must be a plain path starting with `/`, and it has four further restrictions:

- It cannot be `/` itself.
- It cannot end in a file name with an extension.
- It cannot start with `/api`.
- It cannot be `/healthz`.

A path such as `/callback` satisfies every rule.